`x-api-key` and `authorization: Bearer` are both valid HTTP headers for passing an API key to Anthropic's Admin API, the endpoints under `https://api.anthropic.com/v1/organizations/*`. A raw HTTP request may use either one. Among Anthropic's own clients, the SDK and `ant` CLI releases that send API version `2026-10-21` put the key in `authorization: Bearer`.